**`McpClientCustomizer` beans**

`McpClientCustomizer` is the bean type through which a Java application customizes the Spring AI client for the Model Context Protocol (MCP). It appears with two type parameters: `McpClientCustomizer<McpClient.SyncSpec>` for sync clients and `McpClientCustomizer<McpClient.AsyncSpec>` for async clients. These beans are among the advanced configuration options available to the auto-configured MCP client used in the Brave Search chatbot quickstart.